# Worked example: mapping a transaction to Legora's review capabilities

Consider a hypothetical legal team advising on a transaction. It has a large set of deal documents to get through and one contract to negotiate. The team wants to know which parts of Legora aOS™ correspond to this work. Legora's Claude Marketplace listing describes aOS as "the agentic operating system for legal work," used to run entire matters end-to-end across jurisdictions, languages, and every stage of legal work.

**Task 1: the large document set.** The matching capability is due diligence. The listing describes it as follows: "Review transaction documents at volume and flag what needs a closer look." The team would expect the set to be reviewed in bulk, with flags showing where lawyers should look more carefully.

**Task 2: the contract under negotiation.** Here the match is contract review. According to the listing, this capability identifies deviations from standard terms and gives a prioritized list of issues to address. The team would expect to see where the contract departs from standard terms, with the issues ordered so that it knows which to take up first.

**How the two results differ.** The first task ends with flagged items from many documents, and the second ends with a ranked list of issues. Both belong to the same matter, which fits the listing's description of aOS as covering every stage of legal work rather than a single task.